Legal-intake software at a small firm runs on Claude Fable 5.1, and its new maintainer suspects that some code rewrites earlier turns before resending a conversation. This matters because of preserved thinking: on Fable 5.1 and the other models that have it, each `thinking` block's `signature` records the system prompt, tools and messages before it, and an edit invalidates the reasoning that follows. The preserved thinking migration workflow includes a scanner that produces a reading list:

```text
python3 shared/preserved-thinking-migration/prefix_diff.py --scan path/to/repo
```

It prints `file:line` leads grouped by cause: timestamps and environment reads inside prompt builders, slicing of the messages array, tool lists mutated after session start, the opening message rebuilt from state, tool results trimmed after the fact, reminder tags stripped with a regex, thinking blocks filtered out, round trips through the app's own message model, media caps and URL re-signing. Each lead needs confirmation before it counts as a finding.